**Decision guide: Interest Group, Working Group or SEP in the MCP community**

A contributor to the Model Context Protocol (MCP) with an idea has three routes: an Interest Group (IG), a Working Group (WG), or a SEP, which is an MCP proposal document. The guidance below reflects SEP-1302, created on 2025-08-05 and preserved as a historical record that does not show later changes.

**You have a topic or a pain point, but no fix yet.** Choose an Interest Group. Its goal is discussion and knowledge-sharing among members who care about the same MCP sub-topic or context. It collects problems, and those problems may or may not turn out to be worth solving with SEPs or other community artifacts. SEP-1302 listed these examples with the Discord channels they used at the time:

| Topic | Channel |
| - | - |
| Security in MCP | #security |
| Auth in MCP | #auth |
| Using MCP in an internal enterprise setting | #enterprise-wg |
| Tooling and practices for hosting MCP servers | #hosting-wg |
| Tooling and practices for implementing MCP clients | #client-implementors |

**You have a specific solution and want collaborators to produce it.** Choose a Working Group. A WG creates deliverables: SEPs, or community-owned implementations of the specification. IGs define problems through discussion, while WGs push solutions forward.

**You are ready to write a proposal.** You can start a SEP without belonging to an IG, and the same is true of starting a WG. Group input is welcome but optional in both cases.

The routes also combine. Consensus formed in an IG is often a good way to justify creating a WG, and a SEP benefits from citing the support of an IG or a WG.